A freelance translator hears a friend describe how Claude follows a packaged routine for producing invoices. She wonders whether she has to move to a different subscription to get the same thing.

The feature is Skills: folders of instructions, scripts, and resources that Claude loads to handle specialized tasks in a repeatable way. Skills are available on all Claude plans, so no plan change is required. There is one prerequisite. Code execution and file creation must be enabled, because Skills need Claude's secure sandboxed computing environment to function.

On the web or in the desktop app, she clicks her name in the lower left corner, goes to Settings > Capabilities, and checks that Code execution and file creation is toggled on. People on Team and Enterprise plans won't see that toggle, because an organization Owner controls it in Organization settings.